**Using different models for the main agent and its workers**

A main agent and the workers it delegates to don't have to share a model in the Claude Agent SDK for Python; each side can be set separately. These workers are called sub-agents, and Anthropic's Agent SDK workshop describes `claude-haiku-4-5` as the fastest of its listed models and a good fit for them. Every starter sub-agent config in that workshop sets its model to `"haiku"`.